**Pass criteria for `drop_block_probe.py --self-test`?**

Check the two replays of the minted thinking block. The honest turn-two replay must come back with nothing transformed:

```text
input_transformations: []
```

The replay with an edited first user message must carry exactly one entry of the form `{"type": "thinking_dropped", ...}` with `reason: "prefix_binding_mismatch"`. That reason means the conversation you sent no longer matches what the block's `signature` recorded, which is the condition Claude's preserved-thinking check detects on models such as Claude Fable 5.1.

Stop measuring if either half fails. No drop on the edited replay means the check isn't running, and a drop on the honest replay means something in the path already edits history. With `--mode error`, expect a 400 on the edited replay instead.